A documentation-fixing bot uses a home-made function for changing lines in Markdown files. It works, so the maintainer asks what switching to Anthropic's version would gain, given that her code would still do the editing.

The Claude API's `text_editor` is one of the Anthropic-schema tools, along with `memory`, `bash`, `computer` and `browser`. Their advantage is that the schemas are trained-in. Claude has been optimized on thousands of successful trajectories that use these exact tool signatures, so it calls them more reliably and recovers from errors more gracefully than it would with a custom tool doing the same thing.

To switch, she adopts the published `text_editor` schema in place of her own. Execution stays with her application, which runs each `tool_use` request and returns a `tool_result`.